After watching a recorded meetup talk from late 2024, a developer wants to copy its demo for a sheet-music app: Claude opening, writing and amending plain-text notation files. She needs to know how much of the demo still applies.

What fits is Claude Platform's text editor tool. Anthropic first released it on October 22, 2024 as `text_editor_20241022`, together with Claude Sonnet 3.5, a model that is now retired. That initial version let Claude view, create and edit files through the commands `view`, `create`, `str_replace`, `insert` and `undo_edit`.

Four of those commands carried forward. The April 29, 2025 release, `text_editor_20250429` for Claude 4, dropped `undo_edit`. For her app, the developer can call the Messages API with a model such as `claude-opus-5-6`, provide the tool with type `text_editor_20250728` and name `str_replace_based_edit_tool`, and handle `view`, `str_replace`, `create` and `insert`.